# Briefing: Four Reasons for Caution About Statistical Claims

**Subject:** warnings given to Claude by the `statistical-analysis` skill in Anthropic's Data Analyst plugin, published in anthropics/knowledge-work-plugins.

**Correlation is not causation.** On finding that A and B are correlated, Claude is told to weigh three other explanations explicitly. Under reverse causation, B causes A. With a confounding variable, some C causes both. Coincidence is the third, since spurious correlations are inevitable once there are enough variables. The skill's illustration permits "Users who use feature X have 30% higher retention" and rules out "Feature X causes 30% higher retention" unless more evidence exists.

**Multiple comparisons.** Some hypotheses will appear significant by chance when many are tested. Across 20 metrics at p=0.05, roughly one false result is expected. Either adjust with the Bonferroni correction, dividing the significance level (alpha) by the number of tests, or disclose the number of tests run. For 20 tests at an alpha of 0.05, the division gives 0.0025. Searching through many segments before one stood out must be noted as well.

**Simpson's Paradox.** A trend visible in aggregated data can reverse when the data is split into segments. In the skill's example, overall conversion rises while conversion falls in every segment, because the mix moved toward a higher-converting segment. The standing instruction is always to check whether the conclusion holds across key segments.

**Survivorship bias.** Analysis can cover only the entities that "survived" into the dataset. A study of active users leaves out those who churned, and a study of successful companies leaves out those that failed. The question Claude is told always to ask is: "Who is missing from this dataset, and would their inclusion change the conclusion?"